Optimizing the prompts of a customer support bot built on Claude requires evidence about how the bot performs. That evidence should be collected methodically, through quantitative methods together with qualitative methods, and measured against the success criteria already set for the project. The same process tells a team whether the solution has reached production readiness. Anthropic's name for the thing to create is a strong empirical evaluation.